**Fewer validation mismatches as a minor security gain in MCP**

A client and a server that assume different JSON Schema versions can validate the same schema differently. Naming one default dialect removes some of that ambiguity and makes behavior across implementations more predictable. For Model Context Protocol (MCP) embedded schemas, this effect was rated a minor security improvement, and beyond it no specific security implications were found in choosing 2020-12 as the default. The assessment belongs to SEP-1613, a Final MCP proposal created 2025-10-06.